A developer who works with Claude has been asked to build a video application that runs on a Linux machine, and she wants an overview of Zoom's building blocks before writing any code. The Zoom plugin covers this. It is a partner-built Claude plugin for planning, building and debugging Zoom integrations, kept in the anthropics/knowledge-work-plugins GitHub repository. Its video-sdk skill includes a Zoom Video SDK Linux API reference, stored at `partner-built/zoom-plugin/skills/video-sdk/linux/references/linux-reference.md`.

The reference lists the SDK's classes by category, each with a short description. Categories include Core SDK, Raw Data Interfaces, Virtual Devices, Senders, Helpers, Streaming, Subsessions and File Transfer, so she can go straight to the group that matches her feature. The file says it draws on https://marketplacefront.zoom.us/sdk/custom/linux/, which is the address she can follow to see where the listing comes from.